An animation studio pins a chat message reminding each production team to pick the right storage and encryption settings whenever it creates a Claude Platform workspace for script tools. People miss the message. **Policy for new workspaces** replaces the reminder. It is an optional setting that applies across the organization and makes newly created workspaces use Enterprise Frontier Safeguards (EFS) controls; EFS is in beta. To set or change it, the studio's administrator opens the Data retention page in the Claude Console, selects **Organization** at the top, and finds **Policy for new workspaces**. There he selects the settings for new workspaces, after adding any bucket or registering any key that he plans to require. Workspaces that already exist stay unchanged, and Anthropic refuses a request to create or change a workspace that breaks the policy.